On Monday, Diego sped up Claude Code for an urgent fix on Claude Opus 5.5. On Tuesday he opens a new session for routine cleanup and notices that the `↯` icon is still beside the prompt, which means he is still paying the higher rate.

This is how fast mode, the faster and more expensive configuration for supported models, behaves by default. On the Anthropic API, fast mode that is turned on in an interactive session persists across sessions on a supported model. Claude Fable 5.2 has an extra condition: there it persists only if it was turned on while using Fable 5.2.

Diego can run `/fast off` now. If he would rather make the decision afresh every time, fast mode can be configured to reset each session, an option called per-session opt-in.